Claude Sonnet 5.6 mirrors the Claude Opus 5.6 changes on the Claude API with a single exception: it does not require data retention. Three of the shared changes affect response handling and conversation history. Structured outputs and strict tools can stop with `schema_enforcement_failed`. Thinking text requested with `display: "summarized"` is delivered only when the thinking block ends. The history-editing check, which concerns edits to earlier turns of a conversation, is enforced for every account.